Ensuring that work matters in the way the scientist wants it to matter, rather than serving ego, is the stated purpose of assessing a research project's impact. That view is the final reminder in "Skill 3: Optimization Function Selection," the guide to choosing evaluation metrics within the scientific-problem-selection skill of the bio-research plugin, which Anthropic publishes in its knowledge-work-plugins repository.